Personal Finance in Claude can't be opened once a paid plan has ended. Ending the plan doesn't disconnect anything, however: linked banks stay linked until the user unlinks them. A person cancelling a Claude Pro, Max, or Ultra subscription who doesn't plan to come back should therefore unlink their banks before the plan ends.